**Virtual background methods on `ZoomMtg` (Zoom Meeting SDK Web Client View)**

`ZoomMtg.isSupportVirtualBackground` checks whether virtual backgrounds are supported in the Zoom Meeting SDK Web Client View, and its `success` callback finds the answer at `data.result.isSupport`. `ZoomMtg.setVirtualBackground` sets a background from an `imageUrl`. `ZoomMtg.getVirtualBackgroundStatus` passes the current status to a `success` callback, and `ZoomMtg.lockVirtualBackground` is the host's method for locking the virtual background.

```javascript
ZoomMtg.isSupportVirtualBackground({
  success: (data) => console.log(data.result.isSupport)
});

ZoomMtg.setVirtualBackground({ imageUrl: '...' });

ZoomMtg.getVirtualBackgroundStatus({
  success: (data) => console.log(data)
});

ZoomMtg.lockVirtualBackground({ lock: true });
```